**Briefing: the "What's new in Claude Code" session at Code w/ Claude 2026**

"What's new in Claude Code" is a session of the Code w/ Claude 2026 event. Its subject is Claude Code, and its listing on claude.com presents it as a summary of what is new in that product. The stated length is twenty minutes.

Anthropic's description of the session reads: "A twenty-minute summary of what's new in Claude Code: what shipped, why we built it, and how to get started." The "we" in that sentence is Anthropic, so the reasons that the session gives are the company's own account of its work.

That description names three topics. One is what shipped in Claude Code. A second is why Anthropic built it. The third is how to get started. All three fall within the same twenty-minute session.

The session's page is titled "What's new in Claude Code | Session | Code w/ Claude 2026", and its address is https://claude.com/code-with-claude/session/tyo-whats-new-in-claude-code.